Priya leads engineering at a logistics company and has been asked to let an AI agent work with the firm's shipping systems. Before choosing tools, she wants to know what the options are. Anthropic's article "Building agents that reach production systems with MCP," published April 22, 2026, names three approaches that teams tend to converge on: direct API calls, command-line interfaces (CLIs), and the Model Context Protocol (MCP). Anthropic says each makes sense somewhere, depending on what is being built. The key distinction is whether a common layer sits between agents and services, and how far it reaches. Direct API calls have no common layer. A CLI supplies a thin one. MCP supplies the layer as a protocol. Priya can sort the three options by asking how much shared layer her agent needs and where it has to reach.